Preserved thinking affects each way of summarizing a Claude API conversation differently. On Claude models that have it, the thinking in turns kept after a summary fares as follows:

- Compaction on demand (beta): the turns keep their thinking, under specific conditions.
- Compaction at a token threshold (beta): they do not.
- A summarizer written by the developer: they do not, because that thinking fails the prefix check.